Agentic Research Workflows are pre-configured patterns supplied with Anthropic's Financial Analysis Solution (FAS), a foundation that financial institutions can use to build AI agents. The patterns cover three kinds of work: equity research, credit analysis and portfolio optimization. They combine web search, document analysis and quantitative modeling.